The infrastructure template at a moving company stamps out every bucket with the same defaults: old objects shift to an archive tier, and some are removed after a while. A developer is about to use that template for the agent that estimates moves from room photos. For self-hosted Claude Managed Agents on Kubernetes, the bucket behind the Files API (in preview), called the file store, has to be set up differently:

- It is private.
- It holds nothing else, so it isn't shared with logs, exports or another application.
- It has no rules that delete objects, archive them or lock them.

The developer therefore creates a new bucket with those template rules removed, then grants the server's workload identity access to it and names it in the server values file.